The `len(toolResults) == 0` check guards a manual tool loop in the Anthropic Go SDK against a rare case on the Claude Messages API: a response whose stop reason is `tool_use` but which holds no tool call. Here `toolResults` is the slice of `tool_result` blocks collected for that response. If it is empty, the loop breaks and sends no empty user message.

```go
if len(toolResults) == 0 {
    break
}
```